Some access rules need logic that static matchers cannot state, such as allowing either of two branch values. Claude Platform's Workload Identity Federation handles these with a Common Expression Language (CEL) expression over one variable, `claims`, holding the whole decoded JWT claim set, nested objects included as nested maps. For instance:

```text
claims.sub.startsWith("repo:acme-corp/") && claims.ref in ["refs/heads/main", "refs/heads/release"]
```

The matcher holding it is `condition`, and it must come out `true`. A loosely written expression widens access beyond what was meant, so static matchers are the better choice whenever they suffice.